You have three ways to get a workspace for Terraform on Claude Models on Google Cloud (Anthropic managed): keep the Default Workspace, create one in the Claude Console, or create one with `anthropic_workspace`, provided that resource lives in a separate configuration. Whichever you pick, its ID is required as `workspace_id` in the Anthropic Terraform provider block. The block is complete once it also has `google_cloud_project` and `platform = "google_cloud"`, which are required as well.